After two weeks with Claude Code, a backend developer named Henrik still works by instinct. He asks for a change, looks at the result, and asks again. He wants a repeatable routine for ordinary working days, from understanding a task through to checking the finished code.

The part of Claude Code 101 titled "Daily workflows" is the place to look. Claude Code 101 is a Claude Academy course, and this third part has three lessons. "The explore → plan → code → commit workflow" names a sequence of four stages. "Context management" follows it, and "Code review" closes the part. Since Henrik already has Claude Code installed and has written prompts, these three lessons in Claude Code 101 match the stage he has reached.